# Worked Example: Building a Request for an Organization's Members with the Compliance API

A developer working with the Claude API's Compliance API wants to know which users belong to a particular organization right now. The matching endpoint is "List organization users", and the request can be assembled from its path template in three steps.

**Step 1: Start from the template.** The method is GET, and the path is:

```
/v1/compliance/organizations/{org_uuid}/users
```

Read from left to right, the path begins with `/v1/compliance`, moves to `organizations`, names one organization, and ends at `users`.

**Step 2: Fill in the organization.** Braces mark `org_uuid` as a path parameter, a placeholder that the caller replaces with a real value. The developer substitutes the identifier of the organization in question for `{org_uuid}` and leaves the other segments unchanged. Asking about a second organization means sending the request again with that organization's identifier in the same position.

**Step 3: Know what is being listed.** This endpoint reports current user members, so it fits the developer's question about who belongs to the organization now. For the data itself, the Compliance API's organization Users reference names an object, `UserListResponse`, which appears under the heading "User List Response". The reference describes that object as "User member information for compliance responses."